Two developers on a growing product team disagreed over a design. Tunde wanted a clever, layered structure, while his colleague preferred something plain. Since they used Claude Code, Tunde wondered whether the shape of the system mattered for how well the tool could keep pace as the company got bigger.

Base44 took a side on this, according to the description of its session at Code w/ Claude 2026, "From one person to 80: Scaling a hypergrowth engineering org with Claude Code." The description names a principle, "elegant simplicity," that kept Base44's architecture intentionally boring. The stated purpose was that Claude Code could keep up at every step, as the company went from one engineer through its acquisition by Wix and a wave of new engineers. The description says the talk goes deep on this principle, and the session has a recording that Tunde and his colleague can watch.